A grant writer at a small nonprofit wanted Claude to draft a funding summary, so she pasted in the annual report, a long chain of board emails and every note she could find. She assumed that extra material could only help, yet the draft overlooked points she cared about.

Her experience matches context degradation, the phenomenon in which giving an AI model more context can make its answers worse. Context means the material supplied to the model, such as documents, messages and instructions. The instinct to include the whole document and every message is natural, but more information does not always mean better answers, and the material in the middle tends to disappear first. When prompting Claude, she should choose what the summary depends on, cut the rest, and put her most important instructions at the beginning and end.